A code review workflow may open a new session against `https://github.com/org/repo` many times over. In the Claude Managed Agents beta, those repeat sessions get going more quickly than they otherwise would. The speedup applies when a future session uses the same repository that an earlier one mounted as a `github_repository` resource, and its cause is that Claude Managed Agents caches GitHub repositories.